Shop owners on a small storefront builder paste in a supplier's spec sheet, choose "short" or "long" from a dropdown, and press Generate to get a product blurb from Claude. There is no field for requests. The developer wonders whether the pasted text counts as users directing Claude.

When Claude Platform offerings are classified as promptable or non-promptable, instructions are limited if end customers (your own customers) only click a button, pick an option, or supply content, and you alone write the instructions. The blurb tool has this shape. A meeting recap is the reference case: you write the instructions, people receive a summary, and the offering is non-promptable. Limited instructions are enough for that result, provided the product enforces the limit. The classification matters when offering Enterprise Frontier Safeguards (EFS) or, on certain models, zero data retention (ZDR).